**Why a user may have to sign in directly in the Browser pane**

Sometimes a task in Claude Desktop on third-party (3P) reaches a sign-in page and no form for a password or one-time code appears, so the user signs in on the website in the **Browser** pane. Several conditions lead there. The device may run a system other than macOS or Windows, or a version before 20.3155.0. The site may be one where the form isn't shown. The task may also belong to a project while `projectCoordinatorEnabled` is set to `true`. Each of these is a limit of the secure sign-in form.